"Did the ferry timetable change this season?" asks a user of an island-hopping travel app, and Claude has no way to know. Another user pastes a link to a harbor notice and asks what it says. The developer is about to write a scraper for both cases.

The web search / fetch tools on the Claude API cover them. They apply when Claude needs information from after its training cutoff, such as news, current events or recent docs, or when it needs the content of a specific URL. Claude issues a query for the timetable question and the URL for the harbor notice. Anthropic executes the request, and the results come back with citations.

These are server-side tools, so the developer declares them in `tools` and writes no execution code.